Whenever Mei asks Claude Code to "open a PR for this change," she also types which branch she is on. She wants that detail passed along automatically.

A Claude Code mod can handle `prompt.submit`, the event for a submitted prompt, and add the branch as context that only Claude reads. This JavaScript hook acts only on prompts that mention a pull request:

```javascript
on('prompt.submit', async ($, e, next) => {
  if (!/\bPR\b|pull request/i.test(e.text)) return next(e)
  const git = await $.process.run(['git', 'branch', '--show-current'])
  if (git.exitCode !== 0) return next(e)
  return next({ ...e, context: [...(e.context ?? []), 'Current branch: ' + git.stdout.trim()] })
})
```

Mei's message looks the same in the transcript, and Claude also reads a line such as `Current branch: feature/auth`. Outside a git repository the command fails, so the `exitCode` check passes the prompt through unchanged. Context that an earlier hook added is kept.